While writing an internal admin tool for a university research lab, Hannah needs to fetch one existing workload sign-in rule and then change it. Out of habit she reaches for `PUT` or `PATCH` for the edit.

The Claude API uses `POST` for that. These rules are federation rules, part of workload identity federation, and the beta endpoints for reading and changing a single one share a path:

```
GET  /v1/organizations/federation_rules/{federation_rule_id}
POST /v1/organizations/federation_rules/{federation_rule_id}
```

The `GET` request is Get Federation Rule, and the `POST` request is Update Federation Rule. Hannah replaces `{federation_rule_id}` with the rule's ID in both. The ID matters, because `POST` to `/v1/organizations/federation_rules` without it is Create Federation Rule.

Her tool needs an OAuth access token with the `org:admin` scope for both calls. Admin API keys are not accepted.